**Six checks before filling an LBO template**

Getting to know a leveraged buyout (LBO) template in Excel means answering six questions. Where does each section live, and which ones feed others? What period does each column represent, is there a "Closing" or "Pro Forma" column, and where do projections begin? Which cells take inputs and which take formulas? What do the row labels actually ask for? Are some formulas already present? What conventions does this template have for signs, subtotals and separate tabs? Anthropic's lbo-model skill, in the model-builder plugin of its financial-services GitHub repository, calls this work the template analysis phase and puts it first.